A stargazing guide answers some turns with Claude Sonnet 5.6 and others with Claude Opus 5.6. To avoid paying for old reasoning, its developer wrote a function that deletes all of it before each new question, and especially after a change of model.

The Claude API already handles both cases, so the function can go. On a later user turn, sending thinking blocks back is recommended: the API keeps or strips them depending on the model and bills only the ones that it keeps. After a model switch, blocks from the other model should be sent as well. The API drops any that the current model can't read, with no charge for them.

Deleting another model's blocks by hand has a cost of its own, because it loses a fallback credit. Each response's `content` should stay in `messages` as one unchanged assistant message.